**Q: I lead a dev team and assumed Anthropic's "Claude Code Live" webinar is just a history of the product. Is there anything practical in it, or can I skip it?**

History is only one of its three topics. "Claude Code Live: Origin story, live demos, & best practices," Anthropic's on-demand technical webinar, lists these things that viewers will learn:

- The origin story and development process behind Claude Code.
- Best practices for integrating Claude Code into existing development workflows.
- A live demonstration showing Claude Code working with real-world codebases.

The second and third topics are the practical ones for a development team, since they address fitting Claude Code into workflows already in place and using it in real codebases.